**`data` and `next_page` in the List Telemetry Destinations response**

`data` and `next_page` are the two fields returned by the Claude API's List Telemetry Destinations endpoint (`GET /v1/organizations/telemetry_destinations`). `data` is an array of TelemetryDestination objects: the destinations on the current page, ordered newest first. `next_page` is either a string or null. As a string it is the cursor for the following page, and on the last page it is null. The destination below is shortened to two of its fields.

```json
{
  "data": [
    {
      "id": "id",
      "type": "telemetry_destination"
    }
  ],
  "next_page": "next_page"
}
```